**My team keeps its service history in Motherboard. If I add the connector, will Claude's answers actually draw on our own records?**

Yes. The Motherboard connector gives Claude read-only access to your company's Motherboard workspace, and its purpose is to let you ask about your own operation and get answers grounded in what your company has recorded. Those records include service tickets, equipment records, standard operating procedures (SOPs) and service manuals. A technician could, for example, ask Claude about earlier service tickets for a piece of equipment and have the reply built from the tickets in the workspace. Because the access is read-only, Claude consults these records and leaves them unchanged.